An operations manager at an advisory firm is reading through the plugin her team is trying out. She wonders what happens when an advisor asks to view the original page behind a CAIS citation: does it send CAISey a fresh question or start another conversation in the advisor's account?

It does neither. To show a page CAISey cited, the Claude for Financial Advisors plugin has Claude call the CAIS tool `render_citation_page` with two values, a `session_id` and a `citation_id`. Claude reads both from the document: the citation ID from the citation text, and the session ID from the last part of the session link for the thread the citation came from. The call asks CAISey nothing and opens no thread. It returns the cited pages as images.